**Several pods are `Terminating`: telling them apart**

With more than one sandbox pod in `Terminating`, you need each pod's session ID to know which ones to act on. For self-hosted Claude Managed Agents on Kubernetes, the ID is on a log line containing `assigned session`. When the search is empty, add `--previous` after `fetch` and run it again, and count the pod as your session's if an ID still doesn't appear. The line comes from the pod's `fetch` container:

```bash
kubectl -n cma logs cma-sandbox-x7k2p -c fetch | grep "assigned session"
```